**Gotchas and worked examples in tax-season-organizer**

The tax-season-organizer skill in Anthropic's small-business plugin includes `reference/gotchas.md`, a file of Good / Bad patterns for common failure modes. It also comes with two worked examples, one for each of its modes. `reference/examples/quarterly-estimate.md` works through a quarterly estimate, and `reference/examples/year-end-1099.md` works through year-end 1099 prep.